A contributor is naming a new exported Go field for the `ant` CLI by hand and is unsure how to capitalize the abbreviations in it.

The review rules in `REVIEW.md` of anthropics/anthropic-cli settle this. Reviewers report as Important any new hand-written public name, parameter or option with a word in the wrong case. In PascalCase and camelCase, an initialism (an abbreviation made of first letters) must be in capitals, as in `APIKey` and `UserID`, unless it starts a camelCase name. A product name that isn't an initialism must keep its capitals, as in `GitLab`.

There are exemptions. A name that overrides or implements an existing one is not reported, and neither is an option that is the same option on another client. Her field is new and matches nothing elsewhere, so the capitalization rule applies to it in full.